**Same prompt, bigger token count**

Suppose an application sends an unchanged prompt after migrating from Claude Haiku 4.5 and sees the token total rise. Nothing in the text grew; the way it is divided into tokens changed. The Haiku model that Anthropic launched on October 7, 2026 turns a given passage into more tokens, and this was named as one of the changes to expect during migration. The cause is the tokenizer that ships with Claude Haiku 5.5 (`claude-haiku-5-5`).